**Batch actions in computer use**

A batch action is a turn in which Claude returns several `tool_use` blocks for Claude Platform's computer use toolset (`computer_toolset_20260801`). Your application runs them in the order they appear. Once one fails, it executes none of the remaining actions, because Claude planned them on the assumption that the earlier ones succeeded. For example, in a batch of `left_click`, `type` and `screenshot`, a failed `left_click` means that neither `type` nor `screenshot` runs. The skipped blocks are still answered with error results.